Every night, a script at a video-streaming startup saves a snapshot of what each Claude Enterprise role is allowed to do, then compares files to work out what changed. The snapshots fill a folder, and assignments of roles to people are not captured at all.

The Compliance API separates the present from the past. List Compliance Role Permissions answers the present-tense question: it shows the permissions currently granted to a role. History lives in the Activity Feed, the Compliance API's queryable record of activities. Historical role assignments and permission changes appear there under the RBAC (role-based access control) activity types, for example `rbac_role_assigned` and `rbac_role_permission_added`.

The startup can call List Compliance Role Permissions to display a role's state today, and filter the Activity Feed by RBAC activity types to build the change timeline that the file comparison was approximating.